Listing flows and listing entry points in Zoom Contact Center use different OAuth scopes, although both are list operations. For the list of flows, the Zoom plugin's `granular-scopes.md` in anthropics/knowledge-work-plugins gives the dedicated scope `contact_center:read:list_flows:admin`. Entry points, whether a given flow's or through the general List entry points endpoint, share a scope with getting and exporting a flow, and that scope is `contact_center:read:flow:admin`.